The hookify plugin's configure command has Claude use the AskUserQuestion tool to ask which rules to toggle. Its example shows these fields, alongside one option per rule:

```json
{
  "questions": [
    {
      "question": "Which rules would you like to enable or disable?",
      "header": "Configure",
      "multiSelect": true,
      "options": [
        {
          "label": "warn-dangerous-rm (currently enabled)",
          "description": "Warns about rm -rf commands"
        }
      ]
    }
  ]
}
```

The option list is shortened here to one entry. Because `multiSelect` is `true`, the user can choose several rules at once.